**Comparison: four boundaries in Claude Managed Agents and what each leaves open**

Several controls in Claude Managed Agents (beta) look like containment, yet each restricts a different thing.

| Boundary | Restricts | Leaves open |
| --- | --- | --- |
| Separate agents in one multiagent session | Tools and conversations | Sandbox, files and vault credentials, which all the agents share |
| Session or deployment budget | Spend at public list prices | Any action taken before the cap |
| IP allowlist (beta) | Where your requests can come from | What the agents themselves reach |
| One workspace per workload | Where the workload can act | Access to several workspaces removes the limit |

When shared files or credentials are unacceptable, replace the single session with two that use separate environments and vaults, and let the application relay only fixed fields, for example an order ID.

A budget pauses the session and each thread at the cap. Requests in progress can still complete and run their tool calls, so the total can exceed it. On a deployment, the cap applies to each session started.

The allowlist makes covered endpoints, including those for agents, sessions and vaults, refuse requests from unlisted addresses. On the covered Managed Agents endpoints this holds for API keys and Workload Identity Federation access tokens, which makes a leaked one much harder to use there. It fits organizations with fixed public addresses under their control, and for Managed Agents it works only on the first-party Claude API. A cloud session has no address to list, so limit the environment's network as well, and keep Claude API keys and access tokens away from the agent, even in a vault.

For workloads of different trust levels, use separate workspaces. Prefer a Workload Identity Federation rule enabled in only one workspace, and otherwise use an API key scoped to it.